# Design note: toolset tools and custom tools in one Claude Managed Agents agent

A release-notes helper must look up a package version on an internal registry and compute how long ago it shipped. The design splits this between two kinds of tool.

Date arithmetic uses the prebuilt toolset, enabled with `{"type": "agent_toolset_20260401"}`, which supplies bash, file read/write/edit, and search tools. These execute in the environment, a container that is part of a session running on Anthropic's infrastructure. The registry lookup is a custom tool that the client runs itself. No outbound network is needed in the container, so the environment uses limited networking.

```python
agent = client.beta.agents.create(
    name="release-notes-helper",
    description="Looks up a package version and reports on it.",
    model=MODEL,
    system="You are concise. Use tools when they help.",
    tools=[
        {"type": "agent_toolset_20260401"},
        {"type": "custom", "name": "get_latest_version",
         "description": "Return the latest released version of a package on the internal registry.",
         "input_schema": {"type": "object",
                          "properties": {"package": {"type": "string"}},
                          "required": ["package"]}},
    ],
    betas=BETAS,
)
environment = client.beta.environments.create(
    name="otel-cookbook",
    config={"type": "anthropic_cloud", "networking": {"type": "limited"}},
    betas=BETAS,
)
```

This is Python SDK code, with `MODEL` as the model ID and `BETAS` as the `betas` value. The agent returns with an `id` and a `version`.

The split is visible when iterating over `client.beta.sessions.events.stream(session.id, betas=BETAS)` in a `with` block:

- `agent.tool_use` reports a tool such as bash, with `name` and `input`.
- `agent.custom_tool_use` asks for the custom tool, with `id`, `name` and `input`.
- `agent.message` holds content blocks with text.
- `session.status_idle` carries the stop reason.

It also shapes OpenTelemetry tracing, which is in beta. Turn, model-request and toolset-tool spans are emitted on Anthropic's side as API spans, so a bash run does not come through the application's own exporter.